**Q: Is my tracing backend compatible with Claude Platform traces? What's the requirement?**

The requirement is a standard OTLP endpoint. Claude's OpenTelemetry traces work with any OpenTelemetry tool that accepts one, so check whether your backend does. If it accepts a standard OTLP endpoint, it can receive traces from Claude Managed Agents, the Messages API, and Anthropic SDKs. Anthropic stated this compatibility on October 14, 2026, when it announced agent observability on the Claude Platform with OpenTelemetry traces in public beta.